**Q: Could our Team plan's API credits be divided between two Claude Console organizations, one for staging and one for production?**

No, the link is one-to-one. A Claude Max, Ultra, or Team plan links to a single Console organization, and a Console organization can receive credits from a single plan. You also can't swap the link back and forth, since changing the linked organization isn't something you can do yourself and requires contacting support. Choose the organization where you plan to build. If staging and production both live in that organization, they draw from the same credit balance, and you can give each its own workspace with a spend limit.